# Code review: telemetry settings for a Claude Code rollout

The change adds team labels and scripted authentication to Claude Code's OpenTelemetry export over `http/json`. The collector's tokens last 15 minutes.

```bash
export OTEL_RESOURCE_ATTRIBUTES="department=engineering,user.id=dev42,ticket=T-88213"
```

```json
{
  "otelHeadersHelper": "C:\\Team Tools\\otel-headers.cmd"
}
```

**Comment 1: `department` is right.** Custom attributes in `OTEL_RESOURCE_ATTRIBUTES` are how Claude Code telemetry distinguishes teams and departments. Pairs such as `team.id=platform` and `cost_center=eng-123` would fit alongside it.

**Comment 2: `user.id` won't take effect as intended.** It matches a standard attribute that Claude Code sets, so the built-in value stays on datapoints and events. Custom values can replace only `client.platform` and the repository attributes. Choose another key name.

**Comment 3: `ticket` may be costly.** Custom attributes go to the OTLP resource block and, by default, onto metric datapoints and events too. A value that differs per ticket is high-cardinality, which increases storage cost in the metrics backend. Remove it, or set `OTEL_METRICS_INCLUDE_RESOURCE_ATTRIBUTES=false` so that custom attributes travel in the resource block alone.

**Comment 4: quote the Windows path.** The `otelHeadersHelper` key in `.claude/settings.json` points to the script that generates headers, and accepts an executable's absolute path or a shell command line with arguments. On Windows, a path containing spaces needs quotes inside the JSON value:

```json
{
  "otelHeadersHelper": "\"C:\\Team Tools\\otel-headers.cmd\""
}
```

**Comment 5: the refresh interval is too long.** Claude Code reruns the helper every 29 minutes unless told otherwise, which exceeds the token lifetime. Shorten the interval with the `CLAUDE_CODE_OTEL_HEADERS_HELPER_DEBOUNCE_MS` environment variable.